**`input: {}` and `partial_json` have different types**

`input: {}` and `partial_json` both appear when the Claude Messages API streams a `tool_use` block, the content block that holds a tool call. The first is an object, sent in the `content_block_start` event. The second is a string, sent in each `input_json_delta` event. The mismatch is by design, because the two values have separate jobs: the empty object marks the slot in the content array, while the delta strings build the real value of the tool input.